The design-space-explore skill in Claude for Manufacturing depends on parametric CAD models. Such a model is built from driving dimensions, so changing a parameter like `wall_thickness` makes the geometry regenerate. The skill warns that many real production models are not properly parametric, and that automated variant generation will not work on one that isn't. It calls this "the single biggest practical risk in the skill."